The context breakdown for the baseline run in the Claude Cookbook's context engineering notebook (March 20, 2026) shows what filled the window of a research agent that used no context management. Of 335,279 final tokens, file-read tool results accounted for about 322,946 tokens in 8 blocks, or 96.3%. Tool-call records, which hold the inputs of the agent's tool calls, took about 1.9%. Agent reasoning text took about 1.7%, and user/task prompts took about 0.1%.